Asking for a haiku makes a compact first test of Claude API streaming from Ruby. The sample request in the Anthropic Ruby SDK holds a single message with the role `"user"`, a token limit of 64000, and a model given as the symbol `:"claude-opus-5-6"`. These values are passed as `messages:`, `max_tokens:` and `model:` to `client.messages.stream`, and the text is then printed as it comes.

```ruby
stream = client.messages.stream(
  model: :"claude-opus-5-6",
  max_tokens: 64000,
  messages: [{ role: "user", content: "Write a haiku" }]
)
stream.text.each { |text| print(text) }
```